An analyst at a consultancy is drawing a timeline of when Claude models came out and when they were marked for phase-out. One release date looks impossibly old, and many phase-out dates are blank. His data comes from the `anthropic_models` data source in the Anthropic Terraform provider, and both oddities match how its two attributes are defined.

`created_at` is an RFC 3339 datetime string for the time at which the model was released. It may be set to an epoch value if the release date is unknown, so such a value should not be plotted as a real release.

`deprecated_at` is an RFC 3339 datetime string for the model's most recent deprecation. It is populated for models in the `deprecated` and `retired` lifecycle stages and is `null` while the model is `active`, which accounts for the blanks.